A data team's manager has two requests about their production reporting agent on the same morning: one analyst thinks it holds access it never uses, and another says it needs one more API.

The openshell-policy quickstart in anthropics/claude-quickstarts, which holds agents in NVIDIA OpenShell sandboxes to a signed network ceiling, routes both through a person during its Run (production) phase.

For unused access, `agentpolicy shrink` serves as a report. It prints the starting grants that no session used in the window (14 days by default). It is run without `--apply`, and a person decides:

```sh
agentpolicy shrink --profile <name>
```

For more access, there are two routes. One is a change to the profile's starting policy, `policy.yaml`, in a pull request. The other is a return to Discover, the staging phase where the agent can propose rules.